**Tracking edits to a Claude Tag Bundle credential**

Editing only a Claude Tag credential's `path_prefixes` leaves no credential event in the Activity Feed, just `ccr_agent_proxy_rule_updated`. Edits to its name, hosts, or `auth` are reported field by field. A change to `allowed_hosts` is listed as `host_constraint`, while `display_name` and `auth` are listed under their own names. Find them in `updated_fields` of `ccr_agent_proxy_credential_updated`. The feed records these changes while the Compliance API is on, whether they come from claude.ai or the beta Claude Tag API for Claude Enterprise.